**Closing a capability gap in a Claude API application**

An application sometimes needs something beyond what Claude can do naturally. A reminder system, for example, needs the exact time, reliable date addition, and a way to set the reminder. A developer could try to word prompts around such gaps, but the recommended route is to give Claude tools, meaning developer-built capabilities it can call, that extend what it can do. Choosing tools over prompt workarounds is presented as a key principle in the Claude Academy course "Building with the Claude API."